A version number alone was how the cluster admin at a stationery wholesaler always referred to charts. Updating Claude's link to the order database, he wants a tighter reference and a look at the output before anything is applied.

The Helm preparation step for an MCP tunnel upgrade in Claude Enterprise pins the chart by both version and digest, using the values already verified with cosign. From the directory holding `values.yaml`:

```bash
helm template mcp-tunnel \
  oci://us-docker.pkg.dev/anthropic-public-registry/charts/tunnel:<chart-version>@<chart-digest> \
  -n mcp-tunnel \
  -f values.yaml > rendered.yaml
```

He then reads every `image` in `rendered.yaml` and continues only if each carries a digest that he verified or built for this release. An install with another name uses that name in place of `mcp-tunnel`. He also confirms that the named install isn't a research preview install of chart 2, which chart 3 must not be deployed over.